**Q: A colleague's script calls `claude-mythos-5-2`. I have an ordinary Claude API account. Can I use that ID too, and am I missing out if I can't?**

Only if your organization has been verified. Claude Mythos 5.2 (`claude-mythos-5-2`) is available to organizations verified through Anthropic's verification programs, and the Cyber Verification Program is one example.

Without that verification, use Claude Fable 5.2, whose ID is `claude-fable-5-2`. All customers on the Claude API can call it. Claude Mythos 5.2 has the same capabilities as Claude Fable 5.2, so the difference that affects you is who has access to each model.